**Q: We standardized on RSA years ago. Can an RSA root serve as the CA for an MCP tunnel in Claude Enterprise, or do we have to switch?**

RSA is allowed under one of the two certificate options for bringing your own certificates. The key rule for the certificate authority (CA) differs between them:

- **Your own CA:** ECDSA only, and the key must have no passphrase.
- **Your own server certificate:** RSA of 2,048 bits or larger, or ECDSA.

An RSA root of at least 2,048 bits therefore meets the key requirement for **Your own server certificate**, but not for **Your own CA**. It still needs to be a private, self-signed root dedicated to the tunnel. If you're creating a new CA anyway, use ECDSA P-384.